**Q: A colleague told me Anthropic's initiating-coverage skill treats stress-testing a DCF as required rather than optional. True?**

Your colleague is right. The skill's valuation reference, in the equity-research plugin of Anthropic's financial-services repository, says: "Always perform sensitivity analysis on key variables." For a discounted cash flow (DCF) model it names four: a two-way table of WACC (weighted average cost of capital) versus terminal growth rate, Base / Bull / Bear revenue growth scenarios, margin assumptions tested through operating leverage scenarios, and terminal multiple sensitivity if the exit multiple method is used. Its illustrative two-way table looks like this:

```
           Terminal Growth Rate
WACC      2.0%    2.5%    3.0%
8.0%      $45     $48     $52
9.0%      $40     $43     $46
10.0%     $36     $39     $41
```